**Q: I'm new to the Anthropic Terraform provider. In the Workspace list, how do I tell whether a Workspace is archived, and what format are the dates and the color in?**

Look at `archived_at` on each item that the `anthropic_workspaces` data source returns. It holds an RFC 3339 datetime string giving when the Workspace was archived, and it is `null` if the Workspace is not archived. The `created_at` attribute uses the same RFC 3339 format for the time of creation. The color is in `display_color`, a hex color code that represents the Workspace in the Anthropic Console.

```hcl
data "anthropic_workspaces" "all" {
  include_archived = true
}

output "archived_names" {
  value = [for w in data.anthropic_workspaces.all.items : w.name if w.archived_at != null]
}
```